**`compact_boundary` in the Claude Agent SDK**

`compact_boundary` is the message subtype that the Claude Agent SDK emits when it has automatically compacted a conversation. Compaction happens as the conversation approaches the auto-compact window: older history is summarized to free space, while the most recent exchanges and key decisions stay intact. The message appears in the stream with `type: "system"` and `subtype: "compact_boundary"`. Python code receives it as a `SystemMessage`. TypeScript code receives it as a separate type named `SDKCompactBoundaryMessage`.